**Claude Haiku 4.5 on Claude Platform on AWS: can it run code?**

*We're an AWS shop and would like a smaller model for simple data tasks. Does the sandbox work with that combination?*

Yes. The code execution tool is available on every model through the Messages API, and Claude Platform on AWS is one of four platforms that offer it. The others are the Claude API, Claude Models on Google Cloud (Anthropic managed) and Microsoft Foundry (hosted on Anthropic).

Claude Haiku 4.5 has one limit to know about. It accepts `code_execution_20260120` and `code_execution_20260521`, but REPL state persistence and programmatic tool calling (calling your own tools from sandboxed code) aren't available on it. Those versions behave like `code_execution_20250825` there, which supports Bash commands and file operations.